**Questions developers ask about file mounts in Claude Managed Agents**

*How does a local file reach the agent?*
Through two calls, shown here in the TypeScript SDK. `client.beta.files.upload({ file })` stores the file and returns an object with an `id`. That `id` then goes into a `file` entry in the `resources` array of `client.beta.sessions.create`:

```ts
const uploaded = await client.beta.files.upload({ file })
const session = await client.beta.sessions.create({
  /* ... */
  resources: [{ type: 'file', file_id: uploaded.id, mount_path: '/data.csv' }],
})
```

*Can `mount_path` be written as `data.csv`?*
No. A `mount_path` must be absolute, so `/data.csv` is the valid form and a relative path is not.

*A test asserts that `session.resources[0].file_id` equals `uploaded.id`, and it fails. Did the mount break?*
The mount is fine and the assertion is wrong. Session creation copies the file, and the copy, which is scoped to the session, gets an ID of its own. The expected relationship is `session.resources[0].file_id !== uploaded.id`.

*Who removes the copy?*
The platform does. The session-scoped copy is garbage-collected with the session, so the client writes no cleanup code for it.

*Does the upload go away at the same time?*
It does not. The original stays until it is deleted explicitly with `files.delete(uploaded.id)`. A nightly job that uploads a fresh CSV for each run and never makes that call leaves one original behind every night.

*Which ID should the job save for cleanup?*
Save `uploaded.id`, because it identifies the original file. The value read from `session.resources[0].file_id` refers to the copy, which needs no action from the client.